**We have around 200 eval cases, and it bothers me that test both picks the best round and supplies our final score. Any way to separate those jobs?**

Yes, at your size there's an option. In default hill-climbing of a Claude-powered app, the test set does both jobs, as you noticed. With a large set, about 150 or more cases, you can carve a third slice called validation. Score validation each round to pick the winner, and hold test back until the end, so the final number is untouched by round selection. Train stays the set whose transcripts the analyzer reads to propose changes.

The third slice is optional. For most evals the extra bookkeeping isn't worth it, so add it only if you want that untouched final number.